`new HashSet<String>()` creates the record of known event ids in the Anthropic Java SDK's reconnect pattern for Claude Managed Agents (beta). After a mid-session reconnect, one event can show up in the listed history and again on the live stream. The client fills the set from history before it tails live events, then dedupes by `id`.

```java
var seenEventIds = new HashSet<String>();
for (var past : client.beta().sessions().events().list(session.id()).autoPager()) {
    Optional<Map<String, JsonValue>> obj = past._json().orElseThrow().asObject();
    seenEventIds.add(obj.orElseThrow().get("id").asStringOrThrow());
}
```

This loop runs with the stream already open.